A paralegal receives a draft assessment full of statute references and has one afternoon before the attorney reads it. He wants to know whether the references can be trusted and which to look up first.

The "Cite check" notice closing the default template of the aia-generation skill (ai-governance-legal plugin, repository anthropics/claude-for-legal) tells him. It warns that regulatory citations in Section 6 and anywhere else were generated by an AI model and have not been verified against primary sources. Before the assessment is certified or relied on, each cited provision needs a check in a legal research tool: Westlaw, EUR-Lex or the firm's platform. The check confirms the pinpoint, currency, and any delegated or implementing acts.

Source tags such as `[EUR-Lex]` or `[web search — verify]` show where each citation came from. Citations tagged `verify` carry higher fabrication risk, so he should check those first.